# Decision Guide: Choosing Claude Code Hooks to Guard, Format or Alert

Claude Code hooks are commands that run automatically in response to events. The questions below follow the recommendations of the claude-automation-recommender skill, which ships in the claude-code-setup plugin of anthropics/claude-plugins-official.

**Does the project contain `.env` files?** The skill's quick reference says to recommend a hook that blocks `.env` edits. Its hooks reference describes this as a PreToolUse hook that blocks Edit/Write to such paths, including `.env.local` and `.env.production`.

**Does it contain lock files?** When Claude finds files such as `yarn.lock`, `Cargo.lock` or `poetry.lock`, the recommendation is a hook that blocks lock file edits. The stated reason is that lock files should only change via the package manager.

**Is it a Go project?** The matching hook runs gofmt on Edit.

**Is it a Rust project?** The matching hook runs rustfmt on Edit. A Rust project that also has `Cargo.lock` meets two rows of the quick reference at once, the rustfmt row and the lock file row.

**Should a command run when an MCP tool asks for something?** Use a Notification hook, which runs when Claude Code sends a notification, and filter it with a matcher. The `elicitation_dialog` matcher triggers when an MCP tool needs input.

**Should a command run once authentication goes through?** The Notification matcher for that event is `auth_success`, which triggers when authentication succeeds.

The file-based questions depend on what Claude detects in the repository. The last two depend on which Claude Code notifications the user wants to act on.